A Bundle repositories update in the Claude Tag API works by replacement, list by list. Each list in the request, `repositories` for write access or `read_only_repositories` for read-only access, overwrites the Claude Tag Bundle's current one, and a list that you omit stays as it was. Any repository missing from a list you send is removed, even one added in claude.ai after your last read. The API is a beta for Claude Enterprise organizations only.